Going from source code to a running AWS deployment without leaving the editor is the aim of a guided five-stage workflow. Codebase analysis opens it and the executed deployment closes it. Between those two come service recommendations, monthly cost estimates, and the generation of Infrastructure as Code (CDK/CloudFormation), in that sequence. This workflow belongs to the Claude marketplace plugin called Deploy on AWS.